The owner of a small fabrication shop asks for a quote on a batch of brackets and never mentions a file type. He plans to send the saved copy on to his customer and does not want it to look like rough notes.

Claude for Manufacturing's shared reply rules address this directly: a document is never saved as `.txt` or `.md`. The rules give two reasons. A plain-text quote reads as a draft nobody finished, and plain text is what a person gets when no format is named. The plugin's skills are instead told to save a customer quote, which counts as a controlled document, as `.docx`, and a table someone works in, such as the internal cost sheet, as `.xlsx`. The quote itself is also printed in full in the reply.